**Turning a non-cached Claude API call into a cached one**

One added key separated the uncached baseline request from the cached requests in the Claude Cookbook prompt caching tutorial (August 14, 2024, Python, `claude-sonnet-4-5`). The baseline sent the book's text block with only `type` and `text`, so no caching was enabled. To have the book stored for reuse, the same block gained `cache_control` with the value `{"type": "ephemeral"}`.

```python
# book_content is the book's text as a string
book = "<book>" + book_content + "</book>"

uncached_block = {"type": "text", "text": book}
cached_block = {"type": "text", "text": book, "cache_control": {"type": "ephemeral"}}
```